**Decision Guide: Can Your Team Use Claude Ship?**

Claude Ship is an Anthropic product that works on pull requests (PRs). Its launch, along with significant updates to Claude Security, was one of two reasons Anthropic's authors gave for writing "The path to an AI-native SDLC: where and how to start" on December 17, 2026, as an expansion of the earlier AI-native SDLC (software development lifecycle) playbook. The other reason was Anthropic's work with more teams of varying maturity, tech debt, budget and organizational structure. The authors kept pointing readers to the playbook and the free Claude Academy course for the final state, and used the new article to answer "how do we get started?"

**What Claude Ship does.** Three parts carry a PR until it is ready to merge. Code Review finds issues, PR Steward (beta) pushes fixes, and Claude Approvals (beta) approves under team policy.

**Questions to settle, as of that article:**

| Question | Why it matters |
|---|---|
| Is the code in GitHub repositories? | Claude Ship needs them. |
| Is the plan Claude Team or Enterprise? | One of these plans is required. |
| Does the organization use Zero Data Retention, the HIPAA configuration or customer-managed encryption keys? | Claude Ship isn't available with any of the three. |
| Do teams use Claude directly or through a cloud provider? | Some features depend on the provider. |
| What must stay in the organization's network? | The article says to identify this as part of reviewing how features fit the stack. |

Because Code Review is part of Claude Ship, the repository, plan and configuration conditions in the first three rows apply to it as well. The article advises settling the provider and network questions before choosing tools.